The call comes first, then its URL, then a pause, then the content, then more of Claude's answer. A stream handler for the Claude Messages API sees the call as a `content_block_start` holding a `server_tool_use` block, and the URL as `partial_json` in an `input_json_delta` sent by a `content_block_delta` event. After the pause, a new `content_block_start` brings a `web_fetch_tool_result`. That sequence is how one use of the `web_fetch` tool appears when streaming is enabled.

```sse
event: content_block_delta
data: {"type": "content_block_delta", "index": 1, "delta": {"type": "input_json_delta", "partial_json": "{\"url\":\"https://example.com/article\"}"}}
```